**Gateway exits at boot with a Postgres connection timeout on Cloud Run**

A Claude apps gateway container on Cloud Run that quits during startup with a Postgres connection-timeout error has no network path to its Cloud SQL database. Check both ends. On the database side, the instance may lack a private IP on the VPC; it should be created with `--no-assign-ip` and with `--network` set to the VPC the gateway uses. On the service side, Cloud Run may not be attached to that VPC at all. Deploying with `--network` and `--subnet` attaches it, a setup called Direct VPC egress.